Claude Models on Google Cloud (Google managed) has a project-level rule for vendors whose customers (end customers) apply to Anthropic for zero data retention (ZDR). The project that serves end customers who aren't approved must have ZDR kept off. Anthropic's approval is what sets which end customers can use ZDR on the models that the vendor's terms cover.